Inside `auth`, the `type` value names the kind of credential that a Claude Tag Bundle stores, and that kind's fields sit beside it in the same object. The Claude Tag API (beta, for Claude Enterprise organizations only) can add, update and delete four types: `bearer` for HTTP headers, `basic` for an HTTP Basic username and password, `gcp_service_account_key` for a Google service account, and `oauth2_jwt_bearer`. For example, this `auth` object puts `username` and `password` next to `type`:

```json
{"type": "basic", "username": "YOUR_USERNAME", "password": "YOUR_PASSWORD"}
```